**How Agent Battle is put together**

Agent Battle is a 45-minute hands-on workshop on Claude Managed Agents, published in Anthropic's `anthropics/cwc-workshops` GitHub repository. Each participant configures an agent by choosing its model, system prompt, skills and MCP tools. Anthropic's cloud runs that agent, and the agent drives a Minecraft bot on the participant's own laptop over MCP. The player with the most diamonds wins, the fewest tokens breaks a tie, and only the best single run counts. The project is a workshop demo that is not maintained, and it is not an official Minecraft event.

Three parties take part in every run: the laptops, Anthropic's cloud, and an event server that sits between them at one URL. The bot on each laptop opens an outbound WebSocket connection to the event server, and that player's Managed Agent reaches the bot through the server.

| Path on the event server | Purpose |
|---|---|
| `/relay/ws` | WebSocket endpoint that the bots dial |
| `/p/<key>/mcp` | MCP endpoint for the per-player Managed Agent |
| `/api` | Leaderboard |
| `/` | Cast view, shown on the projector |
| `/admin` | The host's panel |

Because the bots dial out, participants never create tunnels and nothing on their machines is exposed. The presenter runbook, `HOST.md`, credits this design with making the event work on venue wifi.

The same runbook says that a host needs exactly one thing: the event server, deployed somewhere with a stable public URL. Opening the scoring window, resetting the board and watching who is connected are all done in the web admin panel, with no shell, no SSH and no on-call engineer.